**Clicked Continue on the Claude Platform on AWS sign-up and now there's a "Sign-up in progress" banner. Safe to close the tab?**

Leave it open and stay on the page. AWS is handling the AWS Marketplace subscription for you, which takes a few minutes, and it redirects you automatically when finished.

For anyone who hasn't reached that point yet, the sequence is short. Open the AWS Console, go to the **Claude Platform on AWS** service page, and click **Sign up**. The Sign-up page lists three sets of terms: Anthropic's End User License Agreement, the AWS Privacy Notice, and the AWS Customer Agreement. Review them, select the agreement checkbox, and click **Continue**. The banner appears after that click.